**I'm drawing up a credentials map for our Claude Managed Agents PR bot. Which secret covers which step?**

The flow has three steps, and two different credentials cover them:

1. The agent edits files in the repository mounted by the session's `github_repository` resource.
2. It pushes the branch with `git` through the `bash` tool. An Anthropic-side git proxy authenticates the push, using the resource's `authorization_token`, a GitHub Personal Access Token.
3. It opens the PR with the GitHub MCP server's `create_pull_request` tool. This call is authenticated by the GitHub MCP OAuth credential stored in a vault, which is attached to the session through `vault_ids`.

On your map, draw the token against the push and the vault credential against PR creation. They are separate secrets.